**Q: I have a folder of source code that isn't a git checkout. I believe the Claude Security plugin can still scan the whole thing. True?**

True: a whole-repository scan works without a git checkout. Git is needed for the other two jobs, scanning changes and suggesting patches. The full requirements for the Claude Security plugin are:

- Claude Code with the plugin installed
- Python 3.9 or newer on `PATH`
- A git checkout for scanning changes and suggesting patches

With Claude Code, the plugin and a suitable Python in place, your folder can be scanned as a whole, though turning that report's findings into patch files would require a git checkout.